An Admin API key will not work for managing service accounts in an organization through the Claude API. The credential needed is an OAuth access token, and that token must have the `org:admin` scope. This rule applies to reads as well as writes, so listing service accounts needs the same token as creating or archiving one. It covers all of the Service Accounts endpoints, whose paths begin with `/v1/organizations/service_accounts`.